Jus AI by Jus Mundi (Light Mode), offered in the Claude marketplace on claude.com for international arbitration work, lists a single tool. That tool is named `legal_research`. No other tool appears under the Tools heading of the listing, which gives access to the Light AI mode from Jus Mundi.